Resource management, reporting and link distribution are the three jobs for which the partner-built Zoom plugin in `anthropics/knowledge-work-plugins` allows the REST path in its SDK-versus-REST routing. The one exception is a user who explicitly asks for a mixed architecture. Someone who wants links for joining from a browser, or who wants to manage meeting resources, should not be routed to a Meeting SDK join implementation. The plugin's `zoom-general` skill directs such requests to `zoom-rest-api`.